Before a release, the lead of a comic-book scripting tool wants to flag every dependency that is still a preview. The tool lets writers pick among five Claude models, each with a toggle for quicker text generation.

The toggle is fast mode, Claude's faster inference configuration at premium pricing, and only one model earns the flag. Claude Opus 5 has fast mode in research preview, on the Claude API, for both the Messages API and Managed Agents. Access comes through an account manager, and Messages API requests need the `fast-mode-2026-02-01` beta header. The other four models, Claude Fable 5.2, Claude Mythos 5.2, Claude Opus 5.6 and Claude Opus 5.5, have the status available wherever they are listed. Moving platforms would not remove the flag, because neither Google Cloud platform nor Microsoft Foundry lists fast mode for Claude Opus 5.